**Q: I get that my best products are promoted. What does the content-strategy skill's 30-day brief suggest for everything else, like the so-so sellers and the stuff that barely moves?**

Anthropic's content-strategy skill, in the Small Business plugin, gives those products their own headings. Middle performers go under "Hold steady", where the aim is to maintain visibility without heavy lift. Slow movers go under "Reposition or pause", with discounting, bundling or pausing as the options to consider. Two more headings round out the brief. "Seasonal opportunities" covers what is coming next month that you should position for now. "Recommended offers" proposes a bundle, discount or free-trial strategy based on your sales data.